**Worked example: a funding officer follows grant output with Claude's bioRxiv connector**

A funding officer wants to know what research her organization has supported in the past year and how much of it has reached a journal. She has connected the bioRxiv connector, which gives Claude access to the bioRxiv and medRxiv preprint servers. Her task is funding agency output monitoring, one of the connector's typical uses alongside literature monitoring and publication tracking.

*Step 1: Find the funded preprints.* She asks Claude for all preprints funded by her organization in the past year and includes its ROR ID in the prompt. The tool for this is search_by_funder, which identifies funders such as NIH, NSF or the European Commission by ROR ID. It suits grant reviewers and funding officers who track grant-funded output.

*Step 2: Inspect individual preprints.* For the manuscripts that matter most to her report, she asks for full details. The get_preprint tool retrieves a specific preprint's full abstract, funding details, corresponding author contact information, license information and PDF URL. It also states whether the preprint has been published in a peer-reviewed journal.

*Step 3: Measure time to publication.* She then asks Claude to compare preprint and publication dates. The search_published_articles tool supplies the preprint DOI, the journal DOI and publication dates for that comparison. If any funded work is on medRxiv, search_biorxiv_publications would miss it, because that simplified tool covers bioRxiv only.

In her report she separates journal-published work from the remaining preprints, which have been screened but not peer-reviewed.